# Worked example: Claude Code variables that depend on a condition

A developer exports four variables, starts an ordinary interactive session, and wonders why little changes.

```bash
export CLAUDE_CODE_EFFORT_LEVEL="max"
export CLAUDE_CODE_EMIT_SESSION_STATE_EVENTS="1"
export CLAUDE_CODE_ENABLE_BACKGROUND_PLUGIN_REFRESH="1"
export CLAUDE_CODE_ENABLE_FEEDBACK_SURVEY_FOR_OTEL="1"
claude
```

**Line 1.** `max` is one of five levels, along with `low`, `medium`, `high`, and `xhigh`. The variable outranks `--effort`, `/effort`, `modelSettings`, and `effortLevel`, so none of those can override it. Two things can still hold the result back: the model must support effort and offer that level, and a `maxEffortLevel` cap continues to apply.

**Line 2.** The `session_state_changed` messages that report the session's state need the Agent SDK or the combination of `--print`, `--output-format stream-json`, and `--verbose`. A bare `claude` launch satisfies neither requirement.

**Line 3.** The plugin refresh belongs to non-interactive mode, where it updates plugin state at turn boundaries after a background install finishes. It ships disabled because the system prompt changes mid-session and prompt caching is invalidated for that turn.

**Line 4.** This variable sends the "How is Claude doing?" session quality survey to your own OpenTelemetry collector as OTEL events, with nothing from the survey going to Anthropic. It is inert unless `CLAUDE_CODE_DISABLE_NONESSENTIAL_TRAFFIC`, `DISABLE_TELEMETRY`, or `DO_NOT_TRACK` is also set, and these lines set none of them. Even with one present, `CLAUDE_CODE_DISABLE_FEEDBACK_SURVEY` and the organization product feedback policy take precedence.

A launch that meets the condition for line 2 looks like this:

```bash
claude --print --output-format stream-json --verbose "Describe this repository"
```